An identity engineer named Tomás routes Claude Desktop's inference through his company's gateway, and the gateway team wants sign-in tokens that are issued for that gateway specifically. Claude Desktop v1.30096.1 (2026-08-13) added the managed configuration subfield `inferenceGatewayOidc.resource` for this case. It is a string holding an RFC 8707 resource indicator, which the app sends on gateway sign-in and on token refresh so that the identity provider (IdP) audience-restricts the access token to the gateway.

In JSON configuration (a local file or bootstrap remote configuration), the path is `inference.credential.oidc.resource`:

```json
{
  "inference": {
    "credential": {
      "oidc": {
        "resource": "<string>"
      }
    }
  }
}
```

Tomás replaces `<string>` with the resource indicator for his gateway. One exception matters: if the IdP is Microsoft Entra ID, `resource` should be left unset.